**The `document` block with a Files API source**

In the Claude Messages API, a `document` content block presents an uploaded PDF or text file to Claude. Its `source` object has `"type": "file"` and the `file_id` returned when the file was uploaded through the Files API. Three optional fields sit beside `source`: `title` holds a document title, `context` holds context about the document, and `citations` set to `{"enabled": true}` enables citations.

```json
{
  "type": "document",
  "source": {
    "type": "file",
    "file_id": "file_011CNha8iCJcU1wXNR6q4V8w"
  },
  "title": "Document Title",
  "context": "Context about the document",
  "citations": { "enabled": true }
}
```